**The three primitives of an MCP server**

A server built on the Model Context Protocol (MCP) offers its functionality through three core primitives: tools, resources and prompts. What separates them is control. An application that uses Claude has three parties that can make decisions, namely the model, the application code and the person using the app, and each primitive belongs to one of them.

| Primitive | Controlled by | What the controller decides |
|---|---|---|
| Tools | Claude | When to call the function |
| Resources | The application | When to fetch the data and how to use it |
| Prompts | The user | When to start the workflow |

*Tools* are functions, and they are described as model-controlled. Claude chooses the moment to call one. The result comes back to Claude, which uses it directly to accomplish the task it is working on.

*Resources* supply data, and they are described as app-controlled. The code of the application determines when a resource is fetched and what happens to the data afterwards. That data usually has one of two destinations: it appears in the user interface, or it is added to a conversation as context.

*Prompts* are predefined workflows, and they are described as user-controlled. A prompt runs when a person takes a direct action, such as clicking a button, picking a menu option or entering a slash command.

The three labels describe who initiates the action. A developer who reads an MCP server's list of primitives can therefore tell which layer of the stack will set each one in motion: Claude for a tool, the app's own code for a resource, and a person for a prompt.